A deployment script could check, before a release goes out, what Claude Haiku 5.5 supports and which limits apply to it. No person has to read a specification table and copy values over, since Claude Platform makes that information available to code. For capabilities and limits of `claude-haiku-5-5`, the interface the script should query is the Models API.